The only database Yusuf's startup operates is an aging PostgreSQL 12 instance, and money for new infrastructure is tight. He is setting up company sign-in for Claude Code and wonders whether to reuse that instance or buy something large.

The Claude apps gateway, a self-hosted service between Claude Code and the model provider, needs PostgreSQL 11 or later. The database backs the device sign-in flow and the rate-limit counters. A managed PostgreSQL service works, including its smallest tier, so nothing large is called for.

His version 12 instance qualifies on one condition: PostgreSQL 11, 12 and 13 require Claude Code v2.1.290 or later on the gateway server, which is higher than the gateway's general minimum of v2.1.195. TLS to the database is recommended; he enables it by adding `?sslmode=verify-full` to the `store.postgres_url` value in `gateway.yaml`.